**Finding working examples to learn from**

Hannah teaches an evening programming course and wants finished, readable examples of code that extends Claude Code from the inside, so that students aren't starting from a blank file.

Anthropic shares sample mods for Claude Code. A mod is a plugin of JavaScript or TypeScript event handlers, and the samples are in the `claude-code/mods` directory of the `anthropics/claude-code-playground` repository on GitHub. Each sample is a complete plugin, with a README that says how it was built.

Two cautions belong in her lesson. The samples are shared as they are, without support. They also run with the user's permissions, so it makes sense to list a sample's hooks (its event handlers) and calls before loading it. After cloning the repository, running `claude plugin validate` in the shell on the sample's directory shows this without running the mod.